**We moved our self-hosted Claude Managed Agents server from the memory store to Postgres. Does `limits.max_active_sessions` still control concurrency?**

It doesn't. `limits.max_active_sessions` (`CMA_LIMITS__MAX_ACTIVE_SESSIONS`) applies only with `store.backend: memory`. There it sets the most sessions that can be running a turn at the same time. The default is `64`, and `0` removes the limit.

With `store.backend: postgres`, use `scheduler.max_concurrent_turns` (`CMA_SCHEDULER__MAX_CONCURRENT_TURNS`), which applies only to that backend. It sets the most turns that one server runs at once and defaults to `128`. Its minimum is `1`, so `0` is not a way to make it unlimited. The Postgres setting is counted per server.